# Decision guide: choosing a mouse action in the Messages API browser toolset

The browser toolset in the Claude Messages API splits mouse work across several actions. Two terms matter throughout. A coordinate target (`BrowserCoordinateTarget`) is a point in viewport pixels, and an element reference (`BrowserRefTarget`) identifies an element found earlier by `read_page` or `find`.

**Does the pointer only need to rest on something?** Choose `hover`. It moves the cursor without clicking, and because its `target` is a `BrowserClickTarget`, a coordinate and a reference are both valid.

**Is a click needed?** Five actions click at a coordinate or on a referenced element:

- `left_click` for a single left-click
- `right_click` for the right button
- `middle_click` for the middle button
- `double_click` for a double left-click
- `triple_click` for a triple left-click, which typically selects a line or paragraph

**Must a key be held during the click?** The inputs of `left_click` and `right_click` include an optional `modifiers` string alongside `target` and an optional `tab_id`. The chord, for example "shift", "ctrl+shift" or "cmd+alt", stays held for as long as the action lasts.

**Is it a drag from one point to another?** Choose `left_click_drag`, which presses at `from`, drags to `target` and releases. Element references are not accepted at either end:

```json
{
  "from": { "type": "coordinate", "x": 100, "y": 200 },
  "target": { "type": "coordinate", "x": 400, "y": 200 }
}
```

**Is it a custom drag?** Start with `left_mouse_down`, which presses the left button at a viewport coordinate and keeps it held, then pair it with `left_mouse_up`, which releases the button. The `target` of `left_mouse_down` is a coordinate target only.